**Q: When the API is overloaded, Claude Code burns through its first retries really quickly. How can I make it wait longer from the start?**

Raise `CLAUDE_CODE_OVERLOADED_RETRY_BASE_DELAY_MS`. It is the starting delay, in milliseconds, of the backoff between retries of a request that the API rejected with a `529` overloaded error. The default is 500 and you can go up to 32000, which spreads the retries over a longer window when the API is at capacity.

```bash
export CLAUDE_CODE_OVERLOADED_RETRY_BASE_DELAY_MS=5000
```

You need Claude Code v2.1.292 or later. The variable does nothing in two cases: when `CLAUDE_CODE_RETRY_WATCHDOG`, the switch for persistent retries in unattended sessions, is set to `1`, and when the rejected request was sent in fast mode.